**Q: Hi all, I'm modeling the Claude Messages API response for our app and got stuck on the `container` part. What's inside it, and how are the skills listed?**

In Anthropic's example response to `POST /v1/messages`, `container` is an object with three fields: an `id` that begins with `container_`, an `expires_at` timestamp, and a `skills` array. Every entry in `skills` describes one skill using `skill_id`, `type` and `version`.

```json
"container": {
  "id": "container_011CpZohnwH4vuy7gazohgSP",
  "expires_at": "2019-12-27T18:11:19.117Z",
  "skills": [
    {
      "skill_id": "pdf",
      "type": "anthropic",
      "version": "latest"
    }
  ]
}
```

The example lists a single skill, `pdf`, whose `type` is `"anthropic"` and whose `version` is `"latest"`. Keep the container's `id` separate from the top-level message `id`, which begins with `msg_` in the same response.